The Claude Code deployment wizard is a planning tool offered on Claude Academy's "Set up and govern Claude Code" page, under the heading "Plan your rollout." It asks a few questions about an organization's environment. From the answers, it produces a Claude Code deployment guide tailored to that environment.